**Q: What's a fair way to see whether Opus 5.5 beats the model I use now for my own work?**

Anthropic suggested a trial in its November 12, 2026 article on Claude Opus 5.5. Pick something you would normally split across several requests, such as a research memo, a variance analysis, or a deck built from an existing doc. Give Opus 5.5 the files and a description of the finished result in one message. Leave the effort setting at Medium, the model's default. Then compare what comes back with what you are used to getting from other models.